The endpoint is saved, the test passed and the checks for prompts and tool calls show as on, but a podcast network's screening server has not received a single live request from Claude.

Its developer has yet to flip the main control of Inference hooks, the Claude Enterprise feature that holds traffic for an allow or deny verdict. **Enforce verdicts** gates Claude on the AI security server's answer for each check that is turned on, and no check switch sends anything while it is off.

After turning it on and confirming, he should allow about a minute for the change to reach every Anthropic server. Requests already in flight finish under the old setting. Switching it off later stops all checks, also within about a minute, and the configuration is kept.